The use-case-triage skill in Anthropic's privacy-legal plugin (claude-for-legal repository) includes a Reasoning field in its output and limits it to 1-3 sentences. What Claude is told to write there depends on the classification. A PROCEED result explains what makes the activity safe under current policy. A result calling for a PIA (Privacy Impact Assessment) or DPIA (data protection impact assessment) explains what creates the obligation. A STOP result identifies which specific policy commitment or principle is in conflict.